Deliverability of an email address already in hand can be tested in Claude Code or Cowork by confirming the address format, checking that its domain accepts mail, and probing the mailbox on the receiving mail server. Valid, invalid and catchall are among the possible results. The RocketReach plugin, listed in the Claude marketplace, performs this test with its verify-email component.